**file downloads logged in Claude compliance activities? which type?**

They are, under `platform_file_content_downloaded`. When a file's content is fetched through `GET /v1/files/{file_id}/content` on the Claude API, the Compliance API feed at `GET /v1/compliance/activities` logs a `PlatformFileContentDownloaded` object. Its `file_id` string holds the tagged ID of the file that was downloaded, so you can match each download to a specific file, and `actor` identifies the caller. To pull just the downloads:

```
GET /v1/compliance/activities?activity_types[]=platform_file_content_downloaded
```

Keep paging until `has_more` is `false`, because a page can return fewer than `limit` activities while more remain.